**Yesterday I spent half an hour explaining my project to Claude. Today I opened a new chat and it had no idea what I was talking about. Did something break?**

Most likely nothing is broken. Unless memory is on, a new Claude chat begins with nothing from your earlier chats. What Claude reads before replying is your message, the rest of that same chat, and whatever files you attach to it, so yesterday's explanation stayed in yesterday's conversation.

With memory off, you need to supply the background again in the new chat, either by typing it or by attaching a file. Claude Academy's AI Fluency for Scientists (beta) course has a section, "Give AI the context and goals it needs," that shows how to make context persist between sessions.